**What goes in the request body to revoke a Claude sign-in if my client authenticates with a JWT assertion?**

Send a POST to `https://auth.claude.com/v1/oauth/revoke` with four JSON fields:

```json
{
  "token": "<the user's newest refresh token>",
  "client_id": "clid_01ABcDeFgHiJkLmNoPqRsTuV",
  "client_assertion_type": "urn:ietf:params:oauth:client-assertion-type:jwt-bearer",
  "client_assertion": "<your client assertion>"
}
```

`token` must be the user's newest refresh token, and `client_id` is your app's own client ID in place of the sample value. The last two fields together form the client authentication: the first holds the fixed URN shown, and the second holds the assertion itself.

This call unlinks the user's sign-in connection (the link between your app and their Claude account), and an unlink can't be undone. The endpoint belongs to signing in with Claude, a Beta Service, so its parameters can change.